The weekly-prep-brief skill in the Common Room plugin places a confirmation step ahead of all research. Claude is told to show the meetings it found, each with its company, day, time and attendees, and to ask the user whether anything is missing or should be excluded. Research on accounts and contacts is then carried out for the confirmed meetings.